**A token URL on a separate host is refused**

An authorization server whose token URL sits on a different origin from its sign-in URL can't have that token URL entered directly when an Owner configures OAuth for an MCP tunnel in Claude Enterprise, unless the URL is under `tunnel.anthropic.com`. The fix is to supply an address under that domain or one that shares the **Authorization endpoint** origin. This restriction belongs to the **Token endpoint** field of the Tunnel OAuth configuration in claude.ai.